**What the Microsoft 365 connector can see in Claude for Government**

The Microsoft 365 connector in Claude for Government works through each member's own identity. Once an administrator has configured it, members connect Microsoft 365 inside Claude Desktop using their own work account. From then on, Claude can reach only the content that the particular member is already able to open, so two members with different Microsoft 365 access give Claude different reach.